# Briefing: Contents, Versions and License of plugin-dev

**What it is.** The plugin-dev plugin, titled Plugin Development Toolkit, is one of Anthropic's own plugins and helps developers build plugins for Claude Code. Its skills load automatically when a user asks a relevant question about plugin building.

**License.** It is distributed under the MIT License.

**Release history.** Version 0.1.1 was the initial release, with seven skills and three validation agents. Version 0.1.2 followed with one listed change: two MCP (Model Context Protocol) reference examples now run a bundled server instead of an npm package.

**Size, as the plugin's README reports it.**
- The 7 core SKILL.md files, one per skill, total about 11,065 words.
- The detailed guides in the reference docs come to about 10,000+ words.
- There are 12+ working examples, spanning hook scripts, MCP configs, plugin layouts and settings files.
- Six utility scripts handle validation, testing and parsing.

**Working examples by skill.** The README lists these for five skills:
- The command-development skill has 10 complete command examples, including review, test, deploy and docs.
- The hook-development skill has 3 complete hook scripts: bash, write validation and context loading. Hooks are event-driven automation.
- The mcp-integration skill has 3 server configurations, for stdio, SSE and HTTP.
- The plugin-structure skill has 3 layouts: minimal, standard and advanced.
- The plugin-settings skill has 3 examples: a read-settings hook, a create-settings command and templates.